While configuring a greenhouse-monitoring summarizer, an engineer wants each Claude call to land in exactly one named place, `us-east5`, and asks what that choice gives up.

On Claude Models on Google Cloud (Google managed), this is a regional endpoint. It sends requests only to the region named, such as `"us-east5"` or `"europe-west1"`, using the host pattern `{region}-aiplatform.googleapis.com`. It is meant for single-region data residency or strict compliance mandates.

There are two trade-offs. First, regional endpoints serve only Claude Sonnet 4.6 and earlier models, so anything newer needs a global or multi-region endpoint. Second, on Claude 4.5 and later models they cost 10 percent more than global, a premium that reflects infrastructure costs for dedicated regional capacity. In the Python SDK, the region goes to the client:

```python
from anthropic import AnthropicVertex

project_id = "MY_PROJECT_ID"
client = AnthropicVertex(project_id=project_id, region="us-east5")
```